**Harnesses that rewrite earlier turns**

Some agent code deletes or rewrites previous entries in `messages` before sending the next request. On Claude Fable 5.1, this invalidates the thinking blocks that follow the edit. Send each assistant turn back exactly as returned and only add new messages after the existing ones, a practice known as append-only history. It is also the remedy when requests fail with this wording:

```text
bound to a different conversation
```